**Where the managed MCP allowlist comes from when sources overlap**

On a machine where several admin sources deliver Claude Code managed settings, the MCP server lock needn't be in the winning source, provided the client runs Claude Code v2.1.273 or later. A lower-ranked admin source can switch it on. With the lock active, the managed allowlist is picked by priority: among admin sources that set `allowedMcpServers`, the highest-ranked one supplies the list. The lock that triggers this behavior is `allowManagedMcpServersOnly`.